# Code review: a streaming greeting script in the Anthropic Ruby SDK

The submitted script calls the Claude API from Ruby and is meant to print Claude's greeting as it streams in.

```ruby
anthropic = Anthropic::Client.new(max_retries: 0)
stream = anthropic.messages.stream(
  max_tokens: 1024,
  messages: [{role: :user, content: "Say hello there!"}],
  model: Anthropic::Model::CLAUDE_OPUS_5_6
)
stream.each { |message| puts(message.type) }
```

**Comment 1: the output is event types.** `anthropic.messages.stream` streams the response with Server-Sent Events (SSE), and `stream.each` visits those events. Printing `message.type` shows what kind of event arrived, while the goal is the greeting itself. The method's helpers include accumulation, SDK-specific events, and a text iterator, and the last of these fits here:

```ruby
stream.text.each { |text| print(text) }
```

**Comment 2: retries are off for the whole client.** Setting `max_retries: 0` in the constructor disables retries on all requests. With the default of 2, the SDK makes as many as three attempts after connection errors, timeouts, 408 Request Timeout, 409 Conflict, 429 Too Many Requests, or 5xx server errors. Remove the option unless that loss is intended. A single call can carry its own value, for example `request_options: {max_retries: 5}` on `anthropic.messages.create`.

**Comment 3: what the built-in retries do with headers.** The status code isn't always decisive. When a response includes `x-should-retry`, set to `true` or `false`, the SDK obeys that header in place of the status. It also waits for the period given in `retry-after` before the next attempt, or else uses a short exponential backoff.